The inventory agents of a bookstore chain are launched by a deployment in Claude Managed Agents, so the developer's own code never makes the call that creates a session. She wants each run held to $3, and she knows that a spending cap cannot be added to a session after it exists.

Deployments cover this case. In Managed Agents (beta, header `managed-agents-2026-04-01`), a deployment accepts the same `budget` as a session and applies it to each session that it starts. The budget is a hard ceiling on list cost, meaning consumption priced at public list rates. The object has the same shape, shown here in Python:

```python
budget={
    "type": "limit",
    "max_list_cost": {"amount": "300", "currency": "USD"},
}
```

The amount is in US cents, so `"300"` is $3. Each started session stops issuing new model requests once its list cost reaches that cap, though the request in flight still completes.